At a game studio, two groups use Claude Code. The tools group pays through API keys, while the engine group works through Claude Enterprise. The lead engineer assumes one agreement about leaving prompts unstored would cover everybody.

Claude Code is eligible for zero data retention (ZDR), the arrangement under which prompts and responses are not stored at rest after a response returns, apart from legal and misuse exceptions. Eligibility comes through two separate offerings:

- **API keys:** pay-as-you-go keys from a Commercial organization are covered when that organization has a Legacy ZDR arrangement for the Claude API.
- **Claude Enterprise:** usage is covered by ZDR for Claude Code on Claude Enterprise, once Anthropic has enabled it for the organization.

The lead therefore has two checks to make. The tools group depends on the first offering and the engine group on the second.